`resources.memory_store.instructions` holds guidance for the agent on how to use one attached memory store. It belongs to the `anthropic_beta_deployment` data source of the Anthropic Terraform provider, where it is a read-only string. The guidance is per attachment, and it is rendered into the memory section of the system prompt. Its maximum length is 4096 characters.